**Use case triage as a gateway in the ai-governance-legal plugin**

Anthropic's claude-for-legal GitHub repository contains a plugin called ai-governance-legal, built for in-house AI governance counsel. One of its skills, use-case-triage, takes a proposed use of AI and sorts it into one of three classes: approved, conditional or not approved. The yardstick is the team's use case registry, the record of use cases the company has classified. Along with the classification, the skill produces the required conditions and next steps, and it flags cross-plugin handoffs, meaning work that should pass to privacy counsel or product counsel.

The skill states its purpose in terms of a familiar office moment: the hallway conversation that opens with "can we just use AI for this?" It aims to stop that conversation by supplying a fast, calibrated answer from the registry. Where the answer is conditional, the goal is to make the conditions concrete and the next step obvious.

A calibrated answer depends on the company's own positions. For that reason the skill tells Claude to begin by reading the practice profile at `~/.claude/plugins/config/claude-for-legal/ai-governance-legal/CLAUDE.md` and to confirm that the registry is populated. If it is not, Claude is told to stop and direct the user to setup. The registry and the red lines in that file are treated as authoritative, and the skill gives its reason: "Generic AI ethics reasoning is not a substitute for what this company has actually decided."

The scope of triage is narrow. The skill calls itself "a gateway, not a destination." Classifying, flagging what is required and routing are its tasks, and a separate skill, aia-generation, does the deep work. The plugin's README adds that every output is a draft for attorney review and not a legal conclusion.